**Q: I already have a git worktree set up. Can Claude Code move into it, or does it only make new ones?**

It can do either. The built-in `EnterWorktree` tool in Claude Code has two uses: it creates an isolated git worktree and switches into it, or it switches into a worktree that already exists. Your existing worktree fits the second use, so there is no need for a new one. When you want an isolated worktree that isn't there yet, the same tool both creates it and makes the switch. Leaving is the job of a companion tool, `ExitWorktree`, which exits the worktree session, keeps or removes the worktree, and returns to the original directory.